A plain quoted string went into `.model(...)` in a Java app that drafts greeting-card verses, and to the author's surprise it compiled. She had expected to need a `Model` object and wants to know whether the shortcut is safe to keep.

Builder methods in the Anthropic Java SDK that accept an enum-like type often come with a `String` overload, which calls `of(...)` on the caller's behalf:

```java
MessageCreateParams params = MessageCreateParams.builder()
    .model("some-new-model") // same as .model(Model.of("some-new-model"))
    .maxTokens(1024L)
    .addUserMessage("Write a four-line birthday verse.")
    .build();
```

The two forms are equivalent, but neither is the first choice. A typed constant such as `Model.CLAUDE_OPUS_5` gives auto-complete and deprecation warnings. Strings and `of(...)` exist primarily for undocumented or not yet supported values while an SDK release that adds them is pending. If her model already has a constant, she should switch to it.